A one-month Claude cost report works well at a telecom provider, and now leadership wants the developer to stretch it over a longer period and break each cost code down further. The tempting move is to edit the dates, append another dimension, and ship.

A check comes first. The report uses the Usage and Cost Analytics API grouped by `tags.claude_apps[cost_code]`, which counts tagged chats and sessions along with claude.ai projects. Grouping by `tags.claude_apps` has limits, and they matter at exactly these two moments: when the date range changes and when another dimension, such as `claude_project_id`, is added.

The planning list is also longer than the points specific to chats and sessions. The considerations for a report by project tag apply to reports with chat and session tags as well. Eligible Claude Enterprise organizations have these reports in beta.